**"The agent says the report is done. Now what?"** I run Claude Managed Agents from a Node service and have no file IDs, just a finished session. What's the sequence for getting the deliverables?

List first, then download. The Files API list call accepts a `scope_id` filter that restricts results to the files that session wrote to `/mnt/session/outputs/`. Pass the beta flag `managed-agents-2026-04-01` in `betas` on the same call. Then fetch each listed file by its ID.

```ts
// TypeScript SDK
const files = await client.beta.files.list({
  scope_id,
  betas: ["managed-agents-2026-04-01"],
});

// repeat for the id of each listed file
const response = await client.beta.files.download(id);
```

Each download returns a `Response`. Since the filter covers `/mnt/session/outputs/`, tell the agent to save its report in that directory.